Helen, an operations director, is curious whether Claude can take over repetitive web work for her customer support staff. She wants to start small, with one team and a few familiar websites, before offering it to everyone.

A pilot of Claude in Chrome does this. Claude in Chrome is a browser extension that lets Claude read, click, and navigate websites, and Team and Enterprise owners manage it in Organization settings > Claude in Chrome. A pilot with a subset of users follows five steps:

1. Enable the extension at the organization level.
2. Configure a restrictive allowlist, the list of sites Claude is permitted to access, limited to specific, trusted sites.
3. Use IT controls to limit which employees can install the extension.
4. Share the article "Use Claude in Chrome safely" with pilot users.
5. Gather feedback and expand access over time.